ListToolsRequest is the Model Context Protocol (MCP) message an MCP client sends to ask an MCP server which tools it provides. The server answers with a ListToolsResult, which contains the list of available tools. If an application's server holds a client connected to a GitHub MCP server, this exchange tells the application what tools that GitHub server offers.